Some content has to survive when Claude summarizes a long conversation, whatever else gets shortened. Error messages stay word for word. Exact identifiers stay, as do user corrections and negative feedback, specific values, formulas or configurations, technical constraints or requirements found along the way, and the precise state of unfinished work. The Claude Cookbook recipe "Session memory compaction" (Anthropic Python SDK) writes this always-keep list into its session memory prompt, inside the `<preserve-rules>` tags.